**Q: I'm brand new to Anthropic's Compliance API. How do I see which organizations sit under our parent organization, and then who belongs to each one?**

Two read endpoints cover this. The first lists the organizations under the parent organization. The second takes one organization's identifier in the path, as `{org_uuid}`, and lists that organization's current user members.

```
GET /v1/compliance/organizations
GET /v1/compliance/organizations/{org_uuid}/users
```

Note the word "current" in the second description: the users endpoint is documented as listing the organization's current members. To cover several organizations, call the users endpoint once for each `{org_uuid}`.